Workers execute tools such as `bash` for self-hosted Claude Managed Agents, and a session depends on one polling its environment. Without a polling worker, Claude goes on replying until the first tool call that needs one. At that point the session waits and reports no error. It picks up again as soon as a worker runs the call. Memory stores that fail to mount are a second cause of a stalled session.